**We use strict mode on our tools. If we add `defer_loading`, will the Claude API recompile the grammar as tools get discovered?**

On Claude 5.5 and earlier models, it won't. For those models the grammar that the API builds for strict mode comes from the full list of tools, so combining `defer_loading` with strict mode doesn't trigger a recompile.

For background, `defer_loading: true` marks a tool that enters Claude's context only after the tool search tool discovers it. The flag changes what Claude sees, but you still send each tool's complete definition in the `tools` array on every request, so the full list includes the deferred tools.

Check which model you're calling: the no-recompile statement is scoped to Claude 5.5 and earlier.